**Starting an eval mid-conversation or with reference files**

To test how a Claude Code plugin handles a follow-up message, a plugin eval case can resume a saved `.jsonl` transcript from its case directory, sending the case's prompt as the next user turn. That transcript is set with `context.history_file`. To let Claude read reference material without changing it, a case can grant read-only access to directories located inside the case directory through `context.add_dirs`. Neither field is accepted in `prompt.md`; both belong in `case.yaml`. `claude plugin eval` requires Claude Code v2.1.269 or later.